Inside the effective organization settings response of Anthropic's Compliance API, `api_keys` belongs to the parent organization, not to the organization you queried. It lists every Compliance Access Key configured for the parent. Changing `{org_uuid}` in `GET /v1/compliance/organizations/{org_uuid}/settings` from one linked organization to another therefore returns the same list. One exception applies: a key for one organization lists only the keys of that organization.